**I'm writing one wrapper that creates Claude Managed Agents sessions on both AWS and Google Cloud. Can it pass the workspace and the location the same way on each?**

It needs two code paths, because Anthropic's examples for the beta Create Session endpoint place these values differently.

Google Cloud (Anthropic managed) builds them into the URL path: the project ID, the `global` location and the workspace ID all appear there, and no `anthropic-workspace-id` header is sent.

```
https://claude.googleapis.com/v1/projects/$ANTHROPIC_GOOGLE_CLOUD_PROJECT/locations/global/workspaces/$ANTHROPIC_GOOGLE_CLOUD_WORKSPACE_ID/invoke/v1/sessions
```

Claude Platform on AWS puts the region in the hostname and sends the workspace ID as a header.

```bash
curl https://aws-external-anthropic.$AWS_REGION.api.aws/v1/sessions \
    -H "anthropic-workspace-id: $ANTHROPIC_AWS_WORKSPACE_ID"
```

That AWS fragment shows only the host and the workspace header; a complete request also needs SigV4 signing, the other headers and the JSON body.